"Audio glitches" appears in the common-issues table of the Zoom plugin's send-raw-data guide for the Zoom Meeting SDK on Windows. The entry concerns a virtual microphone, which is custom audio sent into a meeting in place of a real microphone. According to the guide, the glitches are caused by a wrong sample rate, and the fix is to use 48000 Hz.